On Friday evening, Hana, a technical writer, had Claude Code rename a term across several documentation files. She quit for the weekend, planning to go through the changes one by one on Monday. After she started Claude Code again, Friday's review was gone.

Replay Theater, the Claude Code mod that offers this step-through of edits, holds its replay in memory for the current session only. Restarting Claude Code loses it, and reloading the plugin loses it as well.

Within a session, the replay stays available until the next turn that edits files, and a turn with no edits keeps the previous one. Hana's way around the loss is to review before she quits: type `/replay` and press Enter, move with `n` and `p`, and close the pane with `c` or `Escape`.